**What is `b.Json` doing in this line?**

*Reading a colleague's C# code for the Claude API and I hit `new ContentBlockParam(b.Json)` inside a `Select`. What's it for?*

That expression converts a content block from a response into a block that a request can carry. In the Anthropic C# SDK, `b` is one item of the reply's `Content`, and passing its `Json` to the `ContentBlockParam` constructor produces the request-side version. Applied to every block, it turns an earlier reply into conversation history:

```csharp
messages.Add(new AssistantMessageParam
{
    Content = first.Content.Select(b => new ContentBlockParam(b.Json)).ToList(),
});
```

In that snippet, `first` is the result of an earlier `client.Messages.Create` call, and `messages` is the `List<MessageParam>` that the next request sends as `Messages`. The file needs `using System.Linq;` for `Select` and `ToList`.